**`rbac_group_grants_owner_access` (Claude organization API error)**

`rbac_group_grants_owner_access` is an error code of the Claude organization API, returned with HTTP status 400. It means that a role attached to an RBAC Group in the request grants owner access. For such a group, the API does not add members (directly or through an invite), remove members, or delete the group. The change has to be made in the organization's admin settings in Claude. Its details object is `RBACGroupGrantsOwnerAccessErrorDetails`, which has this field:

```
error_code: "rbac_group_grants_owner_access"
```